A production work order that ran on two different shifts will show two rows, and neither is an error. The reason is that rows on the `production_output` tab are identified by three things together: production work order, shift and production day. That combination is the tab's grain, defined by the contract. The data-consolidate skill in Claude for Manufacturing measures uniqueness at this grain when it tests for Class 8, the duplicate key, rather than on the work order number alone.